The eligibility mark on a Claude API user profile is required to offer zero data retention (ZDR) to one of your customers (an "end customer"). Marking uses the `platform-efs-attestation-2026-11-05` beta. After you mark the profile, send its ID on each request for that end customer. A mark covers only the end customer you checked, so don't reuse their user profile for anyone else.